A person who wants to communicate more clearly with AI will find that goal among the objectives of "AI Fluency: Framework and foundations" on Claude Academy. The course approaches it through foundational prompting techniques and through three kinds of describing, labeled Product, Process, and Performance. Within the course's four-competency 4D framework, this skill carries the name Description.